**Q: Where do I actually set `WIN32`? We have one Zoom Windows SDK project in Visual Studio and another on CMake.**

A: It goes in the project's preprocessor definitions, and the Zoom plugin's build-errors guide (Anthropic's knowledge-work-plugins repository) shows a form for each build system. For Visual Studio, put it in the `.vcxproj` file:

```xml
<PreprocessorDefinitions>WIN32;_DEBUG;_CONSOLE;%(PreprocessorDefinitions)</PreprocessorDefinitions>
```

For CMake, attach it to your target as a private compile definition, replacing `YourTarget` with the target's name:

```cmake
target_compile_definitions(YourTarget PRIVATE WIN32)
```

The guide requires this because the Zoom Windows SDK wraps platform-specific methods in `#if defined(WIN32)`, so either project needs the definition for the SDK interfaces to behave correctly.